Replying in the right Slack thread does not require a database or a long-lived connection when the channel and thread travel in session metadata. In one stateless webhook bridge, those values are saved as an `@mention` creates a Claude Managed Agents session, and they are read again on the `session.status_idled` webhook so the answer is posted in-thread. Anthropic's claude-quickstarts repository offers this bot as the Managed Agents: Slack quickstart.